A Model Context Protocol (MCP) implementation that parses responses cannot assume every response has an `id`. In the 2026-07-28 schema, a successful `JSONRPCResultResponse` always includes one, but the response that reports a failure may arrive without it. The failure form has `jsonrpc: "2.0"`, a required `error` of type `Error`, and an optional `id` of type `RequestId`, and its name is `JSONRPCErrorResponse`.

```typescript
interface JSONRPCErrorResponse {
  jsonrpc: "2.0";
  id?: RequestId;  // optional here, required in JSONRPCResultResponse
  error: Error;
}
```